**Before and after: Claude Code behavior changes of August 25, 2026**

Claude Code 2.1.243 and 2.1.246 both shipped on August 25, 2026. Five changes altered habits that users had formed on earlier versions.

**Changing directory (2.1.246).** *Before:* after `/cd`, the new directory's configuration took effect on `--resume`. *After:* project settings, hooks, `.mcp.json` servers, skills and agents applied right after the move. The `.mcp.json` servers stayed behind their usual approval prompt.

**Starting `/code-review` (2.1.246).** *Before:* Claude could not start it on its own in several setups. *After:* it also could on Bedrock, Vertex AI and Foundry, through the Claude apps gateway, and when telemetry or non-essential traffic was disabled.

**Network requests from sandboxed Bash (2.1.243).** *Before:* the tool's prompt listed allowed hosts, which led Claude to assume that unlisted ones were blocked. *After:* the list was gone from the prompt, so Claude attempted requests and the user could approve new hosts.

**Computer use on macOS (2.1.243).** *Before:* Finder was not handled like other apps. *After:* a click on a Finder window, the desktop or the Dock required granting Finder in the access dialog.

**The cross-session messaging inbox socket (2.1.243).** *Before:* the 30-second rule below did not apply. *After:* a connection that sent no complete line within 30 seconds was closed. Scripts that post to the socket should wait until their data is ready and only then connect.